User, Owner, and Primary Owner are the three organization roles in Claude for Government. A member's role is chosen from the Role dropdown on the Users page. Tenant administrator is separate from these roles. Each organization should keep at least two Primary Owners, so that one can always promote a replacement. If directory groups set roles, change the group in the identity provider instead.